For its more complex property management needs, AppFolio required a model able to process nuanced context. The company's team found that ability essential in one Claude model and reported a much higher acceptance rate with it, which AppFolio attributed to better-informed and more intelligent responses. Anthropic's case study of AppFolio identifies that model as Claude 3.5 Sonnet.